# Resources in the Model Context Protocol

A server built on the Model Context Protocol (MCP) can expose data to its clients through **resources**. The closest comparison is a GET request handler in a typical HTTP server: the client asks for information and the server hands it over. Resources suit cases where something has to be fetched, as opposed to cases where an action has to be performed.

## What a resource returns

A resource behaves as a read-only endpoint, and it can return any type of data, including strings, JSON and binary files. Because the content varies so widely, each resource carries a `mime_type`, a label such as `text/plain` or `application/json` that hints to the client what kind of data is coming back.

## How a client reaches a resource

Every resource is exposed through a URI, which is essentially an address. The exchange has two steps:

1. The client sends a `ReadResourceRequest` containing the specific URI it wants.
2. The MCP server responds with the requested information.

## Two kinds of address

MCP servers define two main types of resources, and the URI tells them apart.

| Type | URI | Example |
|---|---|---|
| Direct resource | Static, with no parameters | `docs://documents` |
| Templated resource | Includes parameters | `docs://documents/{doc_id}` |

A server that holds a collection of documents can use both types. The direct resource `docs://documents` is one fixed address, which fits a list of everything available. The templated resource `docs://documents/{doc_id}` has a placeholder in braces, so the client fills in a document ID to say which document it wants to read.